An integration test at a veterinary-clinic network fetches one real Cowork session and compares it with a saved snapshot. Months later the opening messages vanish. Eventually the request fails altogether.

Both failures follow from retention on the Compliance API local session messages endpoint (Claude Enterprise only). Once a session's earliest calls pass the retention period, the transcript opens with one `content_unavailable` placeholder, whose `provenance.reason` is `retention_elapsed`, and the retained messages follow it. After every call has aged out, the endpoint returns 404 Not Found.

That status alone can't identify the cause. Sessions that don't exist, sessions in organizations the key cannot read, and sessions under zero data retention return 404 as well. A malformed session ID gets 400 Bad Request.

A sturdier test takes a recent ID from `/v1/compliance/apps/sessions/local` on each run and has separate cases for 404 and 400.